**Why do MCP webhook deliveries have both a `webhook-id` and an `eventId`? Seems redundant.**

They identify different things. In the MCP Events extension (SEP-3415, created 2026-10-05, Final), `webhook-id` is transport-level: it names one delivered message so that a receiver can discard retries, as Standard Webhooks intends. `eventId` is application-level and names the upstream event. One upstream event can match several subscriptions that deliver to the same receiver. If those deliveries reused the `eventId` as their `webhook-id`, a receiver deduplicating on `webhook-id` would accept the first one and silently drop the others. Keeping the two apart lets each subscription's delivery get through.